A local history society has thousands of transcribed letters that need a short summary each. The volunteer developer wrote a loop that sends them to the Claude API one at a time and waits for every reply, although nobody will read the results until the archive opens next month.

Work that doesn't need an immediate response belongs on the Message Batches API, which costs 50 percent less. A set of summaries that would use $80 USD of credit as regular requests would use $40 USD as batch work. For a developer relying on the $100 USD monthly API credit from Claude Max, that leaves more of the balance for other things before it expires. The society's live visitor chat does need immediate answers, so it stays on regular requests.